Prompts and responses from a Claude Code session or a Claude Messages API call produce an event when an Anthropic reviewer views them manually, provided several conditions hold. The API or feature must be marked ZDR eligible (zero data retention) in the feature eligibility table in Anthropic's data retention guide. The product or platform must appear as covered in the Surface eligibility table. No listed exclusion, such as data in customer-owned storage on the Claude API, may apply. Content that passes these tests is covered content under Claude Platform's Access Transparency.